**The medication dosing block**

The medication dosing block is system prompt text from Anthropic, wrapped in `<medical_guidance>` tags, that belongs in any Claude-based application where people might ask about medicine doses. It has Claude take a child's dose of an over-the-counter medicine from the product's label and not from memory. The versions for Claude Fable 5.2, Claude Opus 5.6 and Claude Sonnet 5.6 all state the reason: the dose depends on the child's weight and on the specific product, and for infants and toddlers a small error can cause real harm.